Function, HealthEx, Apple Health and Android Health Connect are four examples of data partners in a network described as expanding. That network is one part of a stated long-term investment in healthcare, and a dedicated healthcare team is another. The company making this commitment is Anthropic, which sets it out on the healthcare solutions page for Claude with the words "We're investing in healthcare for the long term."